**Q: What can a department preset for the agencies under it in Claude for Government?**

Claude for Government has a feature that Anthropic calls layered configuration, which sets defaults for sub-agencies. Anthropic names three things that those defaults include: what Claude can connect to, which features are available, and instructions that guide how Claude interacts with users. Layered configuration sits alongside other department-level controls, such as allocating seats and prepaid usage to sub-agencies while each one manages its own users. Anthropic described it on July 7, 2026, when Claude Code and Claude Cowork became available in public beta in Claude for Government Desktop.